Every few weeks, Hana discovers that a tool on her laptop is several versions old because she forgot to upgrade it. She does nearly all her backend work from a shell prompt, and she wants a coding assistant that lives there too, without becoming one more thing to keep current by hand.

The Claude Code terminal CLI matches how she works. It is the full-featured command-line version of Claude Code, and it lets her edit files, run commands, and manage an entire project without leaving the terminal. For installation she should pick the native install, which is the recommended method. Native installations update themselves in the background, so she stays on the latest version with no upgrade step. Homebrew and WinGet installations of Claude Code, by contrast, do not auto-update.